**Situations behind `rate_limit_error`**

Despite its name, the Claude API's `rate_limit_error` (HTTP 429) is not only about rate limits. It is returned when an organization:

- hits a rate limit,
- reaches the monthly spend cap of its usage tier, or
- reaches a spend limit on the Claude Code workspace.

Ramp limits are a further source: if usage rises sharply, a 429 can arrive although you remain within your rate limits. It can also carry the code `schema_compilation_rate_limit_exceeded`, which concerns compiling JSON output schemas.